Finishing a month-end close means posting final adjustments, finalizing the financial statements in a hard close, locking the period, distributing the reporting package, updating the forecast and holding a retrospective. Responsibility for these six activities falls to the controller, FP&A and finance leadership. The close-management skill in Anthropic's finance plugin schedules all of them on T+5, five business days after month-end and the final day of its typical 5-day close calendar.